A ticket in the backlog of a sailing-club scheduling app reads, "Tell Claude Platform on AWS about our AWS-managed encryption key." The developer who picks it up has the key in AWS KMS but no idea which dashboard screen accepts it.

The place is the Data retention page of the Claude Console, at `platform.claude.com/data-controls/retention`. Its **Encryption keys** section is shown while **Organization** is selected in the dropdown menu at the top of the page, so he selects that first. Registering AWS KMS keys there takes the Admin role.

The same page holds one more item he may notice: the **HIPAA compliance** card, available to the Admin role in organizations with an active private offer for Claude Platform on AWS. It is a separate setting from the keys, and enabling HIPAA readiness is permanent for the organization.